**Lowered the budget on my deployment, but the session that's running right now still has the old cap. Why?**

A Claude Managed Agents scheduled deployment (beta header `managed-agents-2026-04-01`) creates a session each time its cron schedule fires, and it copies its `budget`, the spending cap, onto that session at fire time. The session holds its own copy afterwards. Updating the deployment's `budget` therefore applies starting with the next fired session, while sessions already running keep the cap they were created with.

To change the cap on the session in progress, update that session directly through its own session update. If you want both the current run and future runs changed, that takes two updates: one on the session and one on the deployment.